A team lead whose molecules are much larger than miniproteins doubts that a benchmark of small proteins says anything about them. She asks what to compare her designs with.

The Binder Gauntlet back-tests page (binder-gauntlet/backtests.md) offers two routes for reproducing its developability comparison. If the designs are small proteins, keep the page's reference panel, whose 24 members run from 58 to 363 residues. Otherwise, pick reference proteins of one's own modality and size that have public sequences. The page points to INN records in ChEMBL and to deposited structures, with the binding partner where those exist.

Her case calls for the second route. With the references chosen, she runs Part B of the `binder-gauntlet` skill, the developability profile, on both them and her designs.